**Q: I thought every Claude client in Go had to be built with `WithAPIKey`. Is it optional, and when would I reach for it?**

It's optional, and it is the exception. The Claude API Go SDK accepts an explicit key in this form:

```go
client := anthropic.NewClient(
    option.WithAPIKey("your-api-key"),
)
```

Use it only when you must inject a specific key into the client. `option.WithAPIKey` comes from `"github.com/anthropics/anthropic-sdk-go/v2/option"`, and `"your-api-key"` is a placeholder, since a real key shouldn't be hardcoded.

Without that need, call `anthropic.NewClient()` with no arguments. It resolves credentials from `ANTHROPIC_API_KEY`, `ANTHROPIC_AUTH_TOKEN` or an `ant auth login` profile, and it is the preferred form for local development.